**Q: Does Claude for Financial Advisors have a standard layout for summarizing what a prospect sent in?**

Yes. Anthropic's Claude for Financial Advisors plugin for Claude Cowork has a prospect-intake skill, and that skill includes a prospect summary template at `skills/prospect-intake/templates/prospect-summary-template.md` in the `anthropics/claude-for-financial-advisors` repository. The title line is "[Prospect Name] — What We Reviewed", and directly beneath it come the date the summary was prepared and the advisor's name:

```
# [Prospect Name] — What We Reviewed
**Prepared:** [date] · **Advisor:** [name]
```

Three numbered sections follow: 1. Accounts in Scope, 2. Holdings Snapshot, and 3. Total Assets Under Review.